**Worked example: two passing verdicts from an LLM judge**

An LLM judge is a model that decides whether a generated answer agrees with a reference answer. The Claude Cookbook guide "Retrieval augmented generation" (July 2, 2024) used Claude 3.5 Sonnet in this role, grading answers that Claude 3 Haiku produced from a knowledge base of Claude documentation. Two recorded verdicts show what the judge tolerated.

*Case 1: a reworded answer.* The reference stated that both Claude 3.5 Sonnet and the Artifacts feature became available on June 20, 2024. Claude 3 Haiku gave the same date for the same two releases, but it dropped the word "both" and arranged the sentence differently. Claude 3.5 Sonnet marked it correct, because the information and meaning were identical.

*Case 2: an expanded answer.* Here the reference explained that the temperature parameter controls the randomness of Claude's output generation. The generated answer said the same and then elaborated on what higher and lower temperatures do. The judge treated those additions as further explanation of the concept, found that they left its meaning unchanged, and passed the answer.

The judge applied the same two checks in both cases. It looked for any contradiction with the reference, and it looked for missing critical information. Neither length nor phrasing decided the result: across the recorded run, Claude 3.5 Sonnet accepted more concise answers, more detailed answers and differently worded answers whenever those two checks came back clean.